Travelers who want a destination spreadsheet that reflects their own trip need to supply the details of that trip: where they might go, when they plan to leave, and which priorities count most. They also name the dimensions to compare, which might be food, culture, relaxation, activities, costs or the ideal length of a stay. These details make up the opening request to the Claude app, which then researches the places and builds the comparison spreadsheet around them.